`default_headers` is where the API key goes when a Python `anthropic` SDK v2 client calls the Claude API through a gateway that authenticates callers with a token. The gateway token becomes the client's credential through `auth_token`, and the key is set by hand as `X-Api-Key`:

```python
client = Anthropic(
    auth_token=token,
    default_headers={"X-Api-Key": api_key},
)
```

The gateway must take its `Authorization` header off the request before forwarding it, because the Claude API expects one credential for each request.